**Planning an A/B test of thinking on versus off with the Claude API. I'll log seconds and quality scores. Anything else I should be recording?**

Add output tokens to the log. When thinking is turned off, some Claude models move their reasoning into the visible reply, so work you expected to remove can reappear as answer text. Turning thinking off usually shortens a task because the thinking tokens are gone, but a reply that grows with relocated reasoning has more to write. A latency column alone won't show that shift. Record output tokens next to seconds for both arms, and keep the quality score, since the setting can cost a large share of quality. Also check that the model accepts the setting at your effort level; some models reject it.